The `action` of a Claude Tag domain entry has the type `allow` or `block`, and it decides whether Claude's matching network requests get through or are refused. An update can move an entry from one to the other, but that request has to carry more fields than an update that merely adjusts which requests the entry matches. Domain entries belong to Claude Tag Bundles and are managed with the Claude Tag API, a beta that only Claude Enterprise organizations can use.